**Q: What does `async_tools` tell me on a deployment?**

In the `anthropic_beta_deployments` data source of the Anthropic Terraform provider, `async_tools` shows whether the agent can keep working and respond to messages while its tool calls run. The setting applies to each session created from that Claude Managed Agents deployment. It is a read-only nested attribute on every entry in the `items` list, and it has two variants, `enabled` and `disabled`. Each variant is itself a nested attribute rather than a Boolean, and the schema lists no fields inside either one.